**Forum thread: "My uploaded file contains only its own name"**

*Question.* I use the Anthropic PHP SDK (0.43.0) with the Claude Files API. After the call below succeeds, the stored file holds the words `upload_me.txt` and none of my document.

```php
$file = $client->files->upload(file: 'upload_me.txt');
```

*Accepted answer.* The `file:` argument does accept a plain string, but it takes that string as the contents to upload. Nothing opens it as a path, so your document on disk was never read.

*Follow-up.* I switched to `file: fopen('upload_me.txt', 'r')` and now I get a `TypeError`.

*Accepted answer, edited.* Opening the file is right, but a raw handle is not an accepted type. Wrap it with `FileParam::fromResource()`. The complete flow looks like this:

```php
use Anthropic\Core\FileParam;

$file = $client->files->upload(
    file: FileParam::fromResource(fopen('upload_me.txt', 'r'), contentType: 'text/plain'),
);

$message = $client->messages->create(
    model: 'claude-opus-5-6',
    maxTokens: 1024,
    messages: [['role' => 'user', 'content' => [
        ['type' => 'document', 'source' => ['type' => 'file', 'fileID' => $file->id]],
        ['type' => 'text', 'text' => 'Summarize this document.'],
    ]]],
);
```

The upload returns an object, and its `id` is what the message uses in place of the file's text. That ID goes under `fileID` in the `source` of a `document` block. The instruction for `claude-opus-5-6` is a separate `text` block, and both blocks sit in the `content` list of one user turn.